**Asking the agent won't reveal a dropped memory change**

To learn whether an agent's update to a shared `read_write` memory store was thrown away, the agent is the wrong place to look: it was never told, and its tool call had succeeded. This holds for discarded edits and for discarded deletions, which occur when the store's copy also changed since the previous sync. In a Claude Managed Agents self-hosted sandbox (beta), the one trace is a warning, and it appears in the log of the worker you run.